**Q: To save space, our chat store keeps only the text of Claude's replies and rebuilds the history from that. Is that okay once we pin MCP tools?**

No. Pinning the MCP connector's tool list uses beta `mcp-client-2026-09-15`, available on the Claude API and Claude Models on Google Cloud (Anthropic managed), and that beta requires each assistant message to go back to the Messages API unchanged. The message's `mcp_tool_listing` blocks have to stay in it. A history rebuilt from text alone loses them, so store the full content of every assistant message and resend it as received.

Check your display code as well. Anything that reads `content[0]` must skip `mcp_tool_listing` blocks instead of treating the first block as the reply. Skip them when reading, keep them when resending, and send the beta on every request.